The systems administrator at a small logistics firm inherits a self-hosted server whose clock has drifted away from the correct time. A colleague asks whether that could explain why dispatchers are sometimes refused entry to the meetings embedded in the company portal, since that server issues their join credentials.

It could. A Zoom Meeting SDK signature includes the time fields `iat` and `exp`, and the Meeting SDK Signature Playbook in the partner-built Zoom plugin for Claude advises keeping them reasonable and accounting for clock skew, meaning a gap between the server's clock and the correct time. Its reason is that server time matters: signatures are generated server-side. The administrator should check the server's clock and the `iat` and `exp` values it produces. The playbook also lists an expired `exp` or `tokenExp` as a cause of "Invalid signature".